**Linking a Managed Agents vault to your own user record**

A credential container for an end user needs a readable label for the Console and a pointer back to the matching row in your database. In Claude Managed Agents, both are set when the container, called a vault, is created. The label goes in `display_name`, and the internal user ID usually goes in the `metadata` dict. With the Python SDK, where `client` is an `Anthropic()` instance, the call is `client.beta.vaults.create`:

```python
vault = client.beta.vaults.create(
    display_name="Cookbook demo user",
    metadata={"internal_user_id": "u_demo_001", "team": "engineering"},
)
```